**Validation results that cannot be fetched later**

After checking a GitHub-hosted plugin marketplace for claude.ai, there is no stored result to look up again, and the Compliance API activity feed shows no entry for the check. A Claude Enterprise admin who wants the outcome later has to save the response when it arrives. That response, from `POST /v1/organizations/plugin_marketplaces/validate_repository` (Validate Plugin Marketplace Repository in the Plugins API), is a `PluginMarketplaceValidationReport`: a report rather than a stored object.